**Shape of computer toolset tool use blocks**

`BetaComputerRightClickToolUseBlock`, `BetaComputerScreenshotToolUseBlock` and `BetaComputerScrollToolUseBlock` are computer toolset tool use blocks in the Claude beta Messages API, and they follow a common layout. `type` is `"tool_use"`, which is also its default. `id` is a string matching `^[a-zA-Z0-9_-]+$`. `input` differs by action, `name` is the action itself, `toolset_name` is `"computer"`, and `caller` is optional. A scroll call with a placeholder `id` looks like this:

```json
{
  "type": "tool_use",
  "id": "example_id-1",
  "name": "scroll",
  "toolset_name": "computer",
  "input": {"scroll_amount": 3, "scroll_direction": "down"}
}
```